**What is Grain in the Claude marketplace, and does it only work with Zoom?**

Grain is a meeting tool listed in the Claude marketplace on claude.com under the tagline "Put your meetings to work", and it can be added to Claude from that listing. It is not limited to Zoom. According to its listing, Grain captures and transcribes meetings where you already have them, and the listing names Meet, Zoom, Teams and Slack, followed by "and more". A team that splits its calls between Teams and Meet, for example, is using two of the platforms that Grain's listing names.